**Four fields inside `attestation` (Claude Compliance API, Security posture)**

`GET /v1/compliance/organizations/{organization_id}/security_posture` returns a list of security controls, and a control's `attestation` object carries four fields. `state` says whether the attestation is in effect, and `attested_at` is the RFC 3339 UTC time at which it was made. `attested_by` identifies the person who attested. `comment` is the text saved with it, at most 2,000 characters long; it is `null` when none was saved or when the top-level `comments_status` is not `available`.

```json
{
  "state": "in_force",
  "attested_at": "2026-10-20T15:04:00.220114Z",
  "comment": null,
  "attested_by": {
    "type": "user_actor",
    "user_id": "user_01WxYzAbCdEfGhJkMnPqRsTu"
  }
}
```